A door, event, quest or switch that does not behave as expected in an RPG Maker MV or MZ game is one of the situations a particular Claude skill is written for. Other listed cases include working on such a game, asking how a part of the project works, and wanting bugs found. The skill meant for these requests is `rpg-maker-helper`, part of oasis-b's RPG Maker Helper plugin.